**Model discovery failures in Claude Desktop on 3P**

Model discovery is the call that Claude Desktop on third-party (3P) makes to an LLM gateway's `/v1/models` endpoint, and it can fail in two ways while it stays on. If the gateway answers with an error, the app falls back to the `inferenceModels` list immediately. If the gateway accepts the call and then hangs, the model list at launch is delayed by up to 30 seconds in Claude Desktop 19.56994.0 or later, and by up to 10 seconds in earlier versions.